**Keeping a fast script and adding judgment**

Two maintainers of an open-source Claude Code plugin disagree. Rafael trusts his quick shell script for obvious cases, while Yuki wants shell commands weighed with more reasoning. They look for a setup that includes both.

The hook migration guide in the plugin-dev toolkit describes a hybrid approach for multi-stage validation. A command hook, which runs a script, and a prompt hook, which asks an LLM, go in the same `"hooks"` array under a `PreToolUse` `"Bash"` matcher:

```json
{
  "PreToolUse": [
    {
      "matcher": "Bash",
      "hooks": [
        {
          "type": "command",
          "command": "bash ${CLAUDE_PLUGIN_ROOT}/scripts/quick-check.sh",
          "timeout": 5
        },
        {
          "type": "prompt",
          "prompt": "Deep analysis of bash command: $TOOL_INPUT",
          "timeout": 15
        }
      ]
    }
  ]
}
```

The command hook, with timeout 5, does the fast deterministic checks that Rafael values. The prompt hook, with timeout 15, handles the complex reasoning that Yuki asked for.